A data scientist at a mid-sized company starts a notebook, and the call that creates an agent comes back with a permission error. She wonders whether she missed a signup or a header.

The knowledge-wiki quickstart runs entirely on Managed Agents, which is in beta and provides the memory stores, agents, sessions and dynamic workflows. Managed Agents is enabled by default for API organizations, and the SDK sends the beta headers. If `client.beta.agents.create` returns a permission error, the quickstart's README says to ask the organization's admin.

Her environment also has to meet two requirements: Python 3.11 or later, and the public `anthropic` Python SDK at version 2.0 or later. The SDK comes with the quickstart's requirements file:

```bash
pip install -r requirements.txt
```